**Deciding whether to keep a review rule**

A shift in recall or noise after you edit `REVIEW.md` could be a real effect or ordinary variation between runs. Claude Code addresses this on the rerun: Claude indicates whether the movement is `more than chance` and advises keeping the rule or not. If noise fell, also ask Claude which comments disappeared, because some may have been real bugs. This comparison is part of an eval run through `/eval-builder`, which tests `/code-review` and is in public beta for Claude subscriptions.